**Only custom tools need a yes or no from my C# client in Claude Managed Agents, correct?**

Not quite. Three kinds of tool call can wait on you: `BetaManagedAgentsAgentToolUseEvent`, `BetaManagedAgentsAgentMcpToolUseEvent` (which also carries `McpServerName`) and `BetaManagedAgentsAgentCustomToolUseEvent`. Whenever one of them arrives with an evaluated permission of `"ask"`, read from the stream item with `e.EvaluatedPermission?.Raw()`, the call is paused and needs a confirmation. All three get the same reply event, `BetaManagedAgentsUserToolConfirmationEventParams`, with `ToolUseID` set to the call's ID and `Result` set to `"allow"` or `"deny"`:

```csharp
var events = client.Beta.Sessions.Events;
Task Send(BetaManagedAgentsEventParams e) => events.Send(session.ID, new() { Events = [e] });
Task Confirm(string id, bool allowed) =>
    Send(new BetaManagedAgentsUserToolConfirmationEventParams { ToolUseID = id, Result = allowed ? "allow" : "deny" });
```

When nobody is watching the run, deny. Never allow every paused call.